For a game studio's asset-renaming agent, a developer wrote a script that downloads a session's entire history and then discards everything except the tool activity with a chain of `if` statements. Messages and status changes make up much of what gets thrown away.

Claude Managed Agents (beta) can do the narrowing in the request itself. The call that lists a session's past events accepts a filter, a list of event type strings, and returns only events of those types. In the Python SDK the parameter is `types`:

```python
events = client.beta.sessions.events.list(
    session.id,
    types=["agent.tool_use", "agent.tool_result"],
)
for event in events.data:
    print(f"[{event.type}] {event.processed_at}")
```

This returns only `agent.tool_use` and `agent.tool_result` events, so the client-side `if` chain can go. Calling `list` without `types` retrieves the full event history instead.